A freelance medical writer has her own Wiley account and uses Claude for drafting. She has been downloading papers one at a time to feed into chats, and she would like Claude to reach the journal literature through her account instead.

She can connect Scholar Gateway, Wiley's connector for Claude, which supplies relevant snippets of peer-reviewed papers with citations and DOI links. For an individual Claude user the setup is short:

1. Navigate to Settings > Connectors.
2. Click "Connect".
3. Follow the instructions to authenticate with the Wiley account.

Her subscription matters too. If she already subscribes to Wiley journals, she needs to upgrade after a trial period to allow AI access; a new subscriber needs to subscribe, subject to a trial period. Scholar Gateway is in beta and covers Wiley content only.